While setting up tools for a small firm, a paralegal has two questions: what decides where a drafted memo is saved, and what judges whether looking across clients' folders is a good idea? In the ai-governance-legal plugin from Anthropic's claude-for-legal repository, the matter-workspace skill, which manages one folder per engagement, does neither.

It does not auto-route outputs. A substantive skill, meaning one that does the legal work, decides where to write. The matter-workspace skill tells that skill which folder is active, not what to put in it.

Nor does it decide whether cross-matter reading is appropriate. That is controlled by the `Cross-matter context:` flag in the practice-level CLAUDE.md, which is `off` by default, and the skill's rule is brief: "It reads the flag and obeys."